**Moving founding clients off the shared back-end identity**

Every request for the founding clients of a construction-bid summarizer is charged through the product's own back-end identity, its operator service account. The team wants each contractor to have a credential of their own.

Those contractors use Linked billing (beta on Claude Platform), paying for Claude usage through their own Claude organization, but they approved only the deprecated scope `org:billing_attribution`. Someone with the Admin role does the Claude Console work in the first two steps:

1. Open the OAuth app's **Permissions** tab, turn on `billing:attribution` under **Billing**, and turn on **Offline access**.
2. Check that the app has a default workspace, where requests with a customer's own access token run.
3. Have each contractor approve again, requesting `billing:attribution offline_access`.

Leave `org:billing_attribution` out of that request, since mixing it in gets `invalid_scope`. So does a request sent within a few minutes of the scope change; wait and retry.